**Working through a misread chart**

A study app for economics students sends photos of textbook charts to Claude through the Claude API for explanation. One student reports that Claude described a rising line as falling, and the developer, Amara, needs an order in which to investigate.

Anthropic recommends three steps when an image interpretation looks wrong. The first is to check the image: it should be clear, of high quality and oriented correctly. Amara finds that the photo was sent upside down and fixes the rotation.

The second step is prompt engineering, meaning refining the instructions sent with the image. She rewrites her prompt to say that the picture is a chart and to ask about the axes first.

If errors continue after both, the third step is reporting: flagging the output with thumbs up/down in claude.ai, or contacting the support team at https://support.claude.com/.